**I have an MCP `session` open in Go and a slice of tools. What hands them over to Claude?**

Call `mcp.NewBetaTools(tools, session)` and use the result with `client.Beta.Messages.NewToolRunner()`, which handles tool execution automatically. That function is one of the client-side MCP helpers in the `mcp` subpackage of the Anthropic Go SDK, which builds on the MCP (Model Context Protocol) Go SDK. Fetch it with:

```bash
go get github.com/anthropics/anthropic-sdk-go/v2/mcp
```

Three more converters sit in the same subpackage. `mcp.ToMessage(message)` reshapes an MCP prompt message into Claude API message format, `mcp.ResourceToBlock(resource)` produces a Claude API content block from a resource, and `mcp.ResourceToFile(resource)` produces a file object for upload.